The Claude Desktop notice about older servers, "Claude may stop connecting to some older servers", comes with steps for dismissing it and for checking HTTPS and SSH servers. Those steps cover two deployments: Claude for Government and Claude Desktop on third-party (3P). One case differs in what users see. In 3P with the Enterprise Admin Console, users don't see the notice, but the security change that it announces applies to them too.